Suspicious behavior in Claude Code can be reported with the `/feedback` command. To lower the risk beforehand, a user reads each suggested command before approving it, checks proposed changes to critical files, and doesn't pipe untrusted content straight to Claude. Scripts and tool calls belong in virtual machines, above all when external web services are involved. Together these habits form Anthropic's best practices for working with untrusted content.